# Decision Guide: Which Zoom Cobrowse SDK Endpoint Answers the Question?

The Zoom Cobrowse SDK API has four endpoint operations, according to the Cobrowse SDK API reference in the partner-built Zoom plugin of Anthropic's knowledge-work-plugins repository. Each operation has its own path template, for four in total. Every one uses the GET method, and Sessions is the only tag, the label under which operations are grouped. Choosing an endpoint comes down to two questions.

**Is the goal a list of sessions?** If so, the choice depends on whether the sessions are live or past.

- For live sessions, call `GET /cobrowsesdk/live_sessions`, whose operation ID is `Listlivesessions`.
- For past sessions, call `GET /cobrowsesdk/past_sessions`, whose operation ID is `Listpastsession`. This ID ends in the singular "session", unlike its live counterpart.

**Is the goal information about one session?** These paths include the `{sessionId}` placeholder, and the choice depends on what is needed from that session.

- For the session's details, call `GET /cobrowsesdk/sessions/{sessionId}`, identified as `Getasession`.
- For the session's users, call `GET /cobrowsesdk/sessions/{sessionId}/users`, identified as `Listsessionusers`.

| Question | Endpoint | Operation ID |
|---|---|---|
| Which sessions are live? | `/cobrowsesdk/live_sessions` | `Listlivesessions` |
| Which sessions are past? | `/cobrowsesdk/past_sessions` | `Listpastsession` |
| What are this session's details? | `/cobrowsesdk/sessions/{sessionId}` | `Getasession` |
| Who are this session's users? | `/cobrowsesdk/sessions/{sessionId}/users` | `Listsessionusers` |

A task that needs a method other than GET has no match in the plugin's inventory, since the four GET operations are all that it lists.